**Sending Claude Code prompts with Ctrl/Cmd+Enter**

Pressing Enter submits a prompt in the Claude Code extension for VS Code unless you change that. Anyone who wants a two-key combination for sending can move the action to Ctrl/Cmd+Enter, which then takes the place of Enter. The alternative is off by default, and the option that turns it on is named `claudeCode.useCtrlEnterToSend`.